**I'm scripting key registration for EFS customers with the `ant` CLI. Can I pass through whatever values they email me?**

Validate them first. When you register a customer's encryption key for Enterprise Frontier Safeguards (EFS) through the Claude Platform Admin API, accept only letters, digits, `:`, `/`, `.`, `-`, and `_` in the key values the customer sends back. Reject anything containing other characters.

The danger comes from how the `ant` CLI reads arguments. It treats a value such as `@.env` as a file name and sends the contents of that file. A customer-supplied string of that form would therefore make your script send a file's contents in place of a key identifier. Because `@` is outside the allowed set, the check blocks that case.